**The inefficiency that prompt caching solves**

Prompt caching exists to remove repeated work in conversations with Claude, including those run through Amazon Bedrock. A follow-up request typically carries the earlier message, Claude's previous response, and a new message. Without caching, Claude meets the earlier message again and must redo the preprocessing (tokenizing, creating embeddings, adding context) that it discarded moments before. With caching, that work is saved after the first request and can be reused for the follow-up.